A procurement specialist has been asked for a short vendor profile before the events team adds a new connector to Claude. He needs to note where the company is based, who it says uses it and where to read more.

The vendor is RSVPify, the event operations platform whose connector appears in the Claude marketplace. RSVPify is headquartered in Chicago, Illinois, and its website is rsvpify.com.

The other details on the listing are RSVPify's own claims, and he records them as such. The company says it is "trusted by over half of the Fortune 500." It also says the platform comes with enterprise-grade security, robust branding controls and bidirectional integrations, meaning integrations that work in both directions. For anything further, the listing points readers to rsvpify.com.